With the quarter ending, a chief of staff must bring several departments together to judge how the product performed and decide what comes next. For that purpose the metrics-review skill in Anthropic's product-management plugin describes the Quarterly Business Review, a strategic assessment lasting 60-90 minutes. Product, engineering, design and leadership attend.

Five items make up the agenda. The group scores the quarter's OKRs (Objectives and Key Results) and analyzes trends over the quarter for all L1 metrics, the health indicators covering stages such as acquisition, retention and monetization. It then looks at year-over-year comparisons, the competitive context of market changes and competitor movements, and what worked and what did not.

The chief of staff should reserve time for the meeting's action: setting OKRs for the next quarter and adjusting product strategy based on what the data shows.